**Self-Check Quiz: Planning a Compliance API Integration**

**1. A design document lists the Compliance API endpoints the team will call. What is still undecided?**

Three things, none of which depends on the endpoints. The team must choose how to consume the Activity Feed (window polling over time ranges, or cursor-driven incremental reads), how the output will correlate with its security information and event management (SIEM) system, and where long-term copies of activity and content will live.

**2. How long does an activity remain in the Activity Feed?**

Activities are retained for 6 years.

**3. An organization first enabled the Compliance API three months ago. Can it fetch ordinary activity from last year?**

No. The 6-year figure describes how long recorded activities are kept. Recording starts at first enablement, and nothing from before that point is backfilled.

**4. Is any event recorded while the Compliance API is off?**

Access Transparency events are, provided that the organization is enrolled in Access Transparency.

**5. One worker retrieves transcripts from the local session endpoints and another from the remote session endpoints. Do they face the same limits?**

Only in part. Both count toward the limit of 600 requests per minute for the parent organization, as does every other `/v1/compliance/*` call, including Activity Feed reads. The worker on the remote session endpoints must also stay within a second request budget that those endpoints carry on top. The local session endpoints have no such additional budget.